An orchard cooperative runs two internal tool servers for its harvest-planning agent: an open weather-station server and a pricing server protected by OAuth. The developer needs to know which one requires extra setup. Both are reached through an MCP tunnel, a research-preview Claude Platform feature that carries traffic to an upstream MCP server without authenticating to it.

For the pricing server, the credential comes from a vault, and the same applies to servers that use a bearer token. On its MCP server card in the Claude Console's Create session dialog box for Claude Managed Agents, the developer clicks **Connect** and saves a credential in a vault. If the card displays **Needs vault** instead, the developer adds, under **Credential vaults**, a vault holding a credential for the **Resolves to** URL. The weather server requires no authentication, so either prompt on its card can be ignored.